# Worked Example: A Tesla Research Document Through the Initiating-Coverage Skill

Anthropic's financial-services repository on GitHub includes an equity-research skill named initiating-coverage. Its Task 1, Company Research, uses Tesla and the date 2024-10-27 to illustrate file naming, and this example follows such a document from draft to reuse.

**Drafting.** Claude writes 800-1,200 words each for Company Overview, Company History and Industry Overview. Management Team receives 1,000-1,400 words. Products & Services and Competitive Landscape take 700-1,000 words apiece, Customers & Go-to-Market and Market Opportunity take 500-700 apiece, and Risk Assessment takes 600-900.

**Testing the draft.** The skill holds that a successful document lets its reader grasp five things. Applied here, they are what Tesla does and how it makes money, the quality and track record of its management team, its competitive position, the size of its market opportunity, and the key risks to consider.

**Saving.** The naming pattern for the Markdown output and the resulting file name are:

```
[Company]_Research_Document_[Date].md
Tesla_Research_Document_2024-10-27.md
```

**Reuse.** The saved file can stand alone as an analysis of the company. Three later tasks in the skill also use it, each in a different way. Financial Modeling (Task 2) reads it for business context when building projections. Chart Generation (Task 4) pulls from it the data for company and competitive charts. Report Assembly (Task 5) builds on it as a foundation, carrying over the Company 101 sections word for word.